**What to call a custom tool in a tool list**

Diego wrote a spending-limit lookup called `check_policy` for a sports club's Python agent on the Claude Agent SDK. He is about to type that bare name into the list of permitted tools, but his activity log shows something longer: `mcp__expense__check_policy`.

The longer form is the right reference. His tool is bundled in an MCP server, `policy_server`, which he registered as `mcp_servers={"expense": policy_server}`. The tool is then referenced as `mcp__expense__check_policy`, and the same string is used in two places: the `allowed_tools` of `ClaudeAgentOptions`, and the `tools` list of an `AgentDefinition`, which defines a subagent.

```python
approver = AgentDefinition(
    description="Approves expenses under policy limits.",
    prompt="You approve expense submissions that are within policy.",
    tools=["mcp__expense__check_policy"],
)
options = ClaudeAgentOptions(
    mcp_servers={"expense": policy_server},
    allowed_tools=["Agent", "mcp__expense__check_policy"],
    agents={"approver": approver},
)
```

The `"Agent"` entry is the tool through which the main agent delegates to `approver`.